**"Continue" is too little to say after a reset**

After each reset, a veterinary clinic's booking-app developer sends Claude the single word "continue." The new context window holds none of the earlier conversation, so that word says nothing about where to work, what to read, or what to check before adding features.

Anthropic's advice for current Claude models is to be prescriptive about how a fresh context window in a long task should begin. Three example instructions cover location, state and a working baseline:

```text
Call pwd; you can only read and write files in this directory.
Review progress.txt, tests.json, and the git logs.
Manually run through a fundamental integration test before moving on to implementing new features.
```

Here `progress.txt` holds freeform notes and `tests.json` tracks test status. For the clinic app, the fundamental integration test is booking one appointment from start to finish.